# Decision Guide: Shaping a Zoom Meeting Object

The meeting lifecycle example in the Zoom plugin's `rest-api` skill (`partner-built/zoom-plugin`, in Anthropic's `knowledge-work-plugins` GitHub repository) supplies sample objects for creating meetings through the Zoom REST API. Three questions lead to the relevant fields.

**Is the meeting a personal room with no set time?** The PMI pattern fits this case. It uses `type: 3`, which the example describes as recurring with no fixed time, together with the setting `use_pmi: true`. The sample omits `start_time` and `duration` and turns on `join_before_host`.

```javascript
const pmiMeeting = {
  topic: 'My Personal Room',
  type: 3,  // Recurring with no fixed time (PMI)
  settings: {
    use_pmi: true,
    join_before_host: true
  }
};
```

**Does it repeat every week at a fixed time?** The schedule then goes in a `recurrence` object on a `type: 8` meeting. The example's weekly series uses these values:

```javascript
recurrence: {
  type: 2,  // Weekly
  repeat_interval: 1,
  weekly_days: '1,3,5',
  end_times: 20  // 20 occurrences
}
```

Here `weekly_days` is one string of day numbers separated by commas, not an array, and `end_times` is a count of occurrences, so this series stops after 20. The value `2` inside `recurrence` means weekly, whereas `2` as the top-level meeting `type` means scheduled.

**Do attendees need a link to sign up?** The registration pattern applies, built on a scheduled meeting with registration settings. Once the meeting is created, the example reads the link from the `registration_url` field of the create-meeting response, held in a variable named `meeting`:

```javascript
console.log('Registration URL:', meeting.registration_url);
```